Common Room's roi-attribution skill has Claude size a slice, meaning the set of rep actions under study, before it attributes any outcomes. The sizing call goes to `commonroom_query_analytics` with `metrics: ["actions"]` and no `groupBy`. It carries the slice's own filters: `personaIds` or `memberIds`, `segmentIds` when the question is about a play (a play is a Common Room segment), and `repMetrics`. To limit the count to particular destinations, the call combines `repMetrics: ["recordsAddedToSep"]` with `sepDestinations`.